**`metadata` update entry**

The `metadata` entry appears in the `updates` array of an `environment_updated` activity from the Claude Compliance API (`GET /v1/compliance/activities`) when the environment's metadata was changed. Only the number of keys is recorded: `previous_num_keys` holds the count before the change, and `current_num_keys` holds the count after it.

```json
{
  "type": "metadata",
  "previous_num_keys": 2,
  "current_num_keys": 3
}
```